The cookbook-audit style guide in anthropics/claude-cookbooks asks notebook authors to state two kinds of learning objective at the start: Terminal Learning Objectives (TLOs) and Enabling Learning Objectives (ELOs). Listing them upfront is half of the instruction. The other half is to map them back in the conclusion. The guide's stated reason for pairing the two steps is that "This creates a learning contract with the user."